# Review: a runbook for refused plugin marketplaces

A teammate proposed this runbook for cases where Claude Code refuses a plugin marketplace whose name impersonates an official Anthropic one:

```bash
# Step 1: drop the refused marketplace
claude plugin marketplace remove anthropic-plugins-v2
# Step 2: rename it in settings
# Step 3: reinstall plugins
```

**Comment 1: say what step 1 destroys.** `claude plugin marketplace remove <name>` does more than unregister the marketplace. It uninstalls the plugins that came from it and deletes their data, options and secrets where it can.

**Comment 2: steps 1 and 2 are reversed for inline marketplaces.** When a settings file declares the marketplace with `"source": "settings"`, removal deletes that entry, which leaves nothing to rename. Rename first: in every settings file that lists it under `extraKnownMarketplaces`, set the entry's key and its `source.name` to one new plain-ASCII name that doesn't look official. An administrator makes this edit when the entry is in managed settings. The old name is removed afterward, by command or in the **Marketplaces** tab of `/plugin`. Claude Code v2.1.292 or later shows this order in the message.

**Comment 3: a restart is missing.** Start Claude Code again before reinstalling, and do so in the project's folder for a project settings file.

**Comment 4: other marketplaces need no removal.** To keep a marketplace that isn't declared inline, wait for its maintainer to rename it in `marketplace.json`, then update:

```bash
claude plugin marketplace update <name>
```